**Self-check: reducing Claude API errors by changing how traffic is sent**

Answer each exercise before reading its solution.

**Exercise 1.** A service on Claude Opus 5.6 builds a new JSON output schema for nearly every request and receives 429s with the code `schema_compilation_rate_limit_exceeded`. What are the options?

*Solution.* The organization has used up its share of time for compiling schemas, a limit that applies on Claude Opus 5.6 and Claude Sonnet 5.6. It can retry later, or it can send fewer different schemas.

**Exercise 2.** In which settings can that condition still be expected more often after the service is down to one schema?

*Solution.* It is more likely on Amazon Bedrock and Vertex AI (where it appears as a 529), with HIPAA readiness, and with a customer-managed encryption key. In those settings, send requests more slowly.

**Exercise 3.** After a 429 from the Claude API, a developer wants to see both the size of the limits and how much room is left. Which response headers answer each question?

*Solution.* The `anthropic-ratelimit-*-limit` headers give the limits. The `anthropic-ratelimit-*-remaining` headers give the remaining quota.

**Exercise 4.** A bulk tagging job already retries with exponential backoff (progressively longer waits) but still sees many 529 Overloaded responses from the Claude API. Name three more things to try.

*Solution.* Switch to another model, bearing in mind that Haiku is often less loaded. Distribute the requests across a longer period. Add request queuing to the job.